**Billing for refusal fallbacks**

Refusal fallbacks, the Claude Messages API beta enabled with the `fallbacks` parameter, re-run a declined request on a fallback model in the same call. Two billing rules apply. A decline that happens mid-stream is billed at normal rates. The rescue, meaning the fallback model's run, is billed at that fallback model's own rates. For a request to `claude-fable-5-2` with `claude-opus-4-8` as fallback, the rescue follows Opus 4.8 pricing.